**What to install before printing Anthropic SDK spans**

Printing spans for Claude requests to the console takes two pieces of software. One is the Anthropic SDK at its latest version, whether freshly installed or upgraded. The other is the OpenTelemetry SDK with a console exporter to do the printing, which you install if your application doesn't use the OpenTelemetry SDK yet. Putting these in place is the first step of setting up OpenTelemetry with the Anthropic SDK.